**Checking how a campaign, event or fundraising page is doing**

Finding out how a fundraising page, an event or a campaign is performing is one task that a nonprofit can hand to Claude. Another is tracing donations, transactions and payout activity across several campaigns. The Claude marketplace lists both as uses of the Givebutter app, which links Claude to a nonprofit's account on the Givebutter fundraising and donor management platform.